**If a note says "no family history of X," clinical-note-extract just labels X as absent and that's the whole answer, yes?**

Only half of it. Under the rules of clinical-note-extract, a skill in Anthropic's experimental Claude for Healthcare plugin, that phrase is encoded on two axes: `absent` for `presence` and `family_member` for `experiencer`, the axis that says whose finding it is. The README notes that a flat enum, a single list of labels, can't represent this.

The rules settle several other cases too. Negation sets `presence: absent`. An indication such as "for DVT prophylaxis" gets `temporality: hypothetical`. A drug class that the note doesn't state is not emitted, and concatenated notes are refused.